The cold emails that Devon gets back from Claude read as if they could come from any company. He does outbound prospecting for a manufacturer of lab equipment and has been giving Claude little more than a company name. Anthropic business development rep John Albert addresses this in his August 7, 2026 article about how Anthropic's business development team uses Claude. His advice is to give Claude examples of how the team works, and his reason is that "Claude drafts against the context you give it." For outbound work, Albert says that context can include examples of messages that worked and the team's ideal customer profile, the description of the accounts that fit best. Devon's next step is to gather his team's successful messages and that profile and provide both to Claude.